# The Claude Models API and How It Describes Models

The Models API is the part of the Claude API that deals with the models themselves. It has two endpoints, and both use the GET method.

```
GET /v1/models
GET /v1/models/{model_id}
```

The first is List Models, which lists available models. The second is Get a Model, which gets one specific model, identified by the `model_id` in the path.

Several named types describe a model. `ModelLine` names a Claude model line, such as `opus` or `sonnet`. It has five values: `"haiku"`, `"sonnet"`, `"opus"`, `"fable"` and `"mythos"`. That set is not closed, because more lines may be added as new values.

Model capability information is held in the `ModelCapabilities` object. The small building block behind individual capabilities is `CapabilitySupport`, an object that indicates whether a capability is supported. It contains one field, a boolean called `supported`, which says whether the model supports the capability in question.

```json
{ "supported": true }
```

Larger capability objects are assembled from this block. `ContextManagementCapability`, which gives context management capability details, shows the pattern. It has its own `supported` boolean and three further fields, one for each context management strategy:

- `clear_thinking_20251015`
- `clear_tool_uses_20250919`
- `compact_20260112`

Each of the three reports whether the strategy of the same name is supported. The value of a strategy field is either a `CapabilitySupport` object or null.